**Explicit marker on the last block with automatic caching**

Automatic caching on the Claude API (the top-level `cache_control` field, where supported) has a rule for requests whose last block already carries an explicit `cache_control` marker. The system compares the two TTL (time to live) settings. If the marker's TTL differs from the top-level field's, the request returns a 400. If they are the same, automatic caching is a no-op. This request fails because a 5-minute default marker meets a 1-hour top-level field:

```json
{
  "cache_control": {"type": "ephemeral", "ttl": "1h"},
  "messages": [
    {"role": "user", "content": [
      {"type": "text", "text": "Final question", "cache_control": {"type": "ephemeral"}}
    ]}
  ]
}
```